**Q: What do I need to save after checking a customer against Anthropic's ZDR list, and do I have to ask the customer to sign up for anything?**

Save three things for each end customer (a customer of your platform) that you check: the list version's ID, which starts with `elst_`, the date, and the result. You need that ID later to mark the end customer as eligible.

The remaining work is yours, and end customers don't have to do anything. A match on the eligibility list doesn't turn on zero data retention (ZDR) by itself. To offer ZDR on the models your terms cover, you also mark the end customer as eligible and separate their traffic from the traffic of end customers who aren't eligible.